**Working out a cache read price from base input**

Five percent of a $2 base input price is $0.10 per million tokens, which is the cache read arithmetic for Claude Sonnet 5.6. The 5% rate also covers Claude Sonnet 5.5, Claude Opus 5.5, and Claude Opus 5.6. A 2.5% rate applies to versions 5.1 and 5.2 of Claude Fable and Claude Mythos. For Claude Haiku 5.5 the prompt caching read rate is 10%, so its $0.10 input tier yields $0.01.